**A schema-documentation agent that quits early**

An agent documents a large database by querying tables through the Claude SDK's tool runner, the helper that drives the tool loop. On big schemas it returns before the document is done.

Resumable Messages, a beta with the header `resumption-2026-10-08`, lets such a turn pause and continue from a token. In the SDK, the `resumption` parameter is accepted by the beta Messages methods, so the call has to go through those:

```json
"resumption": { "type": "enabled" }
```

Enabling it doesn't keep the loop going on its own. Without automatic resuming, a tool runner stops at `max_tokens` or the server timeout, and the application resumes the turn. With automatic resuming, both the tool runner and the SDK's thread helper resume the turn for the developer.